**What async tool calls depend on**

Async tool calls on the Claude API, where a slow custom tool is answered at once and its result follows later, have two firm requirements. The model must support async tools, and your application must have a tool loop of its own. A third condition is tied to how you send requests: anyone using the SDK or the CLI should be on its latest version.